**Annotated terminal session: first afternoon with the CLI worker**

Marta has created a Claude Managed Agents environment with `config: {type: "self_hosted"}` and generated its environment key in the Console. She now needs a worker, the process that pulls work from Anthropic's queue and executes tools on her machine. She uses the one built into the `ant` CLI.

```sh
export ANTHROPIC_ENVIRONMENT_KEY=sk-ant-oat01-...
ant beta:worker poll --environment-id env_... --workdir /workspace
```

Her agent now has six tools from this worker and cannot get more from it: `bash`, `read`, `write`, `edit`, `glob` and `grep`. She presses Ctrl-C during a run and the process does not vanish at once. On SIGINT or SIGTERM it first drains in-flight work, then exits cleanly.

```sh
export ANTHROPIC_ENVIRONMENT_ID=env_...
ant beta:worker poll
```

This shorter form works because omitted flags fall back to `ANTHROPIC_ENVIRONMENT_ID` and `ANTHROPIC_ENVIRONMENT_KEY`. It has a side effect she did not intend. Without `--workdir`, the default `.` applies, so tools operate in, and are sandboxed to, whatever directory she launched from. `--max-idle` is at its default of `60s` as well.

```sh
ant beta:worker poll --environment-key sk-ant-oat01-... --workdir /workspace
```

Here she tries a different key. The flag wins over the exported variable, so nothing needs unsetting. For `--unrestricted-paths` and `--log-format` she reads `ant beta:worker poll --help`.

```sh
ant beta:worker poll --on-work ./start-sandbox.sh
```

Her last experiment gives each session a fresh container. The poller calls her script, `start-sandbox.sh`, for every work item, and the container that it starts has `ant beta:worker run --workdir <dir>` as its entrypoint. A session that needs memory stores would use the SDK worker as the entrypoint instead.